**Q: We're starting to script Claude Tag Bundles from Python and I'm unsure what the Anthropic SDK covers. Can it create a Bundle or rename one?**

It can from version 2.25.0 of the Anthropic Python SDK, released on 2026-12-22. That version added support for creating and renaming Claude Tag Bundles, and it also added support for Claude Tag Bundle credentials and domains.

An earlier release, version 2.21.0 (2026-12-14), added read-only repositories to Claude Tag Bundles. If your script only involves read-only repositories, that support dates from 2.21.0. Creating or renaming Bundles, or working with their credentials and domains, calls for the support added in 2.25.0.